A freelance web developer is using up his Claude Code allowance faster than he expected. He has the effort level at max, runs workflows regularly, and suspects some tools return huge outputs, but he doesn't know where to look first.

The `/usage` command is the place to check. Claude Code 2.1.299 added warnings to `/usage` for four things:

- max effort
- workflows
- always-on context
- large tool results

He types the command in a session:

```
/usage
```

Three of his suspicions, max effort, workflows and large tool results, match warnings on that list. The fourth, always-on context, is something he had not thought about. Since the warnings were added in 2.1.299, he needs that release or a later one to see them.